A support engineer is puzzled: a teammate's role looks like it has access to everything, yet he has been asked whether that really includes every last feature and every model. The documentation for `anthropic_rbac_role_permissions`, a data source in the public-beta Anthropic Terraform provider, gives the limits. The blanket mode `capability_access_all`, an `action` found on `organization` grants, gives the role every product-feature entitlement except `inference_hooks_inspection`. A role holds that one only through its own permission row. The mode also grants no model-access entitlements.

He can check for the separate row directly, with `max_items` left unset so that all items are fetched:

```hcl
data "anthropic_rbac_role_permissions" "teammate" {
  rbac_role_id = var.rbac_role_id
}

output "has_hooks_inspection" {
  value = contains(
    [for p in data.anthropic_rbac_role_permissions.teammate.items : p.action],
    "inference_hooks_inspection"
  )
}
```